Two consultants are comparing notes on Zoom account setup. One client has staff who sign in through the company's single sign-on (SSO) system. The other client runs its own onboarding process and wants accounts created without email.

The "User and Meeting Creation Chain" guide in the Zoom plugin for Claude (`partner-built/zoom-plugin` in `anthropics/knowledge-work-plugins`) lists an action for each case, passed in the `action` field of `POST /users`.

For the first client, `ssoCreate` creates an SSO user. Activation happens through SSO login, and the guide marks the action as best for enterprise SSO.

For the second client, `custCreate` creates a user without email. Activation is manual, and the guide marks it as best for custom workflows.

The two actions sit alongside `create` and `autoCreate` in the guide's list of four user action types.